An office assistant at a landscaping company has been asked to link the firm's online quote-request forms to Claude. Before starting, he wants to know whether he can do it himself or needs someone with more permissions.

The Cognito Forms listing in the Claude marketplace states two conditions for its connector, the link that lets users create forms and manage form data from within Claude. It is available on Pro, Team, and Enterprise plans. Setting it up requires Administrator access in the user's Cognito Forms organization.

He therefore has two things to check: that the plan is Pro, Team, or Enterprise, and that whoever performs the setup is an Administrator in the company's Cognito Forms organization. If he lacks that access, a colleague who has it needs to do the setup.